Pulling a header value out of a raw response needs no edit after upgrading to `anthropic` Python SDK 1.x, even though the object underneath now belongs to `httpx2`, the fork that replaced `httpx`. The attributes on the new types match the old ones exactly. Code that names a class is different: annotations and `isinstance` tests written against the old `httpx` classes break. This rule covers `.headers`, `.url` and `.http_response` on raw and streaming responses, along with `APIConnectionError.request` and `APIStatusError.response`.

```python
raw.headers["request-id"]                # unchanged
isinstance(raw.headers, httpx2.Headers)  # was httpx.Headers
```